**Cleaning up after a local run of the Kubernetes agent example**

After trying Anthropic's pod-per-session Kubernetes example for the Claude Agent SDK locally on kind, there are two things to clear away: the kind cluster and the `certs/` directory of TLS certificates for the egress proxy. One script in the claude-cookbooks example handles both, running `kind delete cluster` and removing that directory. That script is `teardown.sh`:

```bash
./teardown.sh
```